Three entries must be sent to add one when a Claude Tag Bundle's write access list already holds `acme-labs/*` and `acme/api` and the new GitHub repository is `acme/web`. In the Python SDK the argument is `repositories=["acme-labs/*", "acme/api", "acme/web"]`. The existing entries are repeated because any list you send becomes the new stored list in full. The read-only list can be omitted, and it then stays unchanged. That is how the Bundle repositories update behaves in the beta Claude Tag API for Claude Enterprise organizations.